Cache reads and cache writes can show up in a session's usage even though the developer never asked for caching. That is expected in one Claude Platform product, where prompt caching cannot be forgotten because it is always on, with entries that last 5 minutes by default. That product is Managed Agents. Code written for the Messages API gets no such default and has to opt in by adding `cache_control` to the request or to its blocks.